**Reading Versus Changing in Adspirer Social Ads**

Adspirer Social Ads is Adspirer's Claude plugin for Meta (Facebook and Instagram) and TikTok advertising. Its listing marks some components as read-only and attaches approval requirements to those that alter an account.

| Component | What it does | Effect on accounts |
|---|---|---|
| `adspirer-social-ads-performance` skill | Analyzes spend, CPA (cost per acquisition), ROAS (return on ad spend), CTR (click-through rate), pacing and period comparisons, with attribution and tracking checks | Read-only |
| `/performance-review` command | Produces a campaign scorecard against the previous period, listing top problems and next actions | Read-only |
| `adspirer-social-ads-optimization` skill | Finds wasted Meta and TikTok spend and improves budget pacing | Gives recommendations and makes user-approved changes |
| Campaign building | Builds image, video, carousel and Advantage+ catalog campaigns on Meta, and video campaigns on TikTok | New campaigns start paused |

Across the plugin, any change to spend requires the user's approval. Pacing appears on both sides of the table: the performance skill reports on it, and the optimization skill works to improve it.

A further skill, `adspirer-social-ads-tools`, is where the choice between reading and writing is made. It discovers and calls Meta and TikTok advertising tools through the Adspirer Social Ads connection. The listing says to use it before tool calls for three purposes: checking schemas, choosing between read and write operations, and handling errors.